**Q: Someone told me a Claude Code plugin manifest can be nothing but a name. True?**

True. The bare minimum `plugin.json` for a working plugin has a single field, `name`:

```json
{
  "name": "hello-world"
}
```

A plugin with this manifest relies entirely on default directory discovery. Because it lists no custom paths, Claude Code finds its components in the standard locations: `./commands/`, `./agents/`, `./skills/`, `./hooks/hooks.json` and `./.mcp.json`. The file itself still has to sit at `.claude-plugin/plugin.json` in the plugin root, since Claude Code will not recognize a plugin without it there.